**Post-incident review: an agent left paused during a shutdown of risk detection**

*An illustrative review for a team that operates self-hosted Claude Managed Agents.*

**Background.** The team had used risk detection, the feature whose checks review agent sessions, for some time. Later, in a separate step, an administrator opened the **Risk detection** page in the console, clicked **More actions**, turned on **Auto-pause**, and confirmed.

**What happened.** A check paused the team's reporting agent. The pause stopped all of that agent's running sessions, blocked new sessions, and ended the sandboxes of all its sessions. Wanting the pauses to end, an engineer set `serve: false` under `risk_detection` in the server's settings file and applied the change. The reporting agent was still paused at that moment, and with the feature turned off on the server, the console could no longer resume it.

**Cause.** The engineer reached for the server-level switch without looking for paused agents first. Risk detection has two levels of shutdown:

- **More actions** followed by **Turn off risk detection** stops the checks from the console.
- `serve: false` under `risk_detection`, once applied, turns off the feature on the server.

The inability to resume is a consequence of the second level. Stopping the checks was all that the engineer needed that day.

**What a different order would not have saved.** The sandboxes were lost when the pause took effect. Resuming an agent doesn't bring them back, so an earlier resume would have restored the agent but none of its ended sandboxes.

**Actions adopted.**

1. List the paused agents before any change to `risk_detection` in the settings file.
2. Resume each one that should run again, and only then apply `serve: false`.
3. Tell agent owners what a pause ends before **Auto-pause** is enabled.